**Thinking blocks give an extra reason to pin**

When a Claude API conversation carries thinking blocks and also uses remote Model Context Protocol (MCP) servers, a 400 error can appear although the application's code is untouched. The trigger is a server altering a tool list that was never pinned: the request that follows may not pass the prefix check on thinking blocks. The safeguard is the MCP connector's tool list pinning (beta), which holds the tools steady through the conversation. Two beta headers offer it, `mcp-client-2026-09-15` and `mcp-client-2026-11-21`, and a request sends just one of them.